**Hooks fire on every run**

Hooks in Claude Code that carry your test, lint and type checks fire on every run. It makes no difference whether you remembered to ask for the check. A stop hook can run the tests and refuse to end the turn on a failure, and a post-tool-use hook can lint and type check after every edit. Once wired, these checks apply to unsupervised runs as well, and Claude can't skip them.